# Code review: background compaction with the Claude API Python SDK

The change under review asks the Claude API for a summary of earlier turns on a background thread, using the compaction-on-demand beta, and swaps it into the history later.

```python
def summarize(messages):
    return client.beta.messages.create(
        model=OTHER_MODEL, max_tokens=MAX_TOKENS, messages=messages,
        betas=["compact-2026-09-04"], compaction={"type": "summarize"},
    )

pending = pool.submit(summarize, history)
...
history[:] = [{"role": "assistant", "content": pending.result().content}]
```

**Match the conversation's settings.** The summary request uses another model and drops the system prompt. Give it the same model, system prompt, thinking, effort and `cache_control` as the conversation, so that it reads the prefix that the conversation has already cached.

**Cache in two places.** Build both kinds of request from one function. That function can set an explicit breakpoint at the end of the system prompt and pass a top-level `"cache_control": {"type": "ephemeral"}`, which asks the API to place a second breakpoint at the end of the message history.

**Snapshot the history.** The thread receives the live list, which keeps growing. Pass `list(history)` and record `held = len(history)` at the same moment.

**Replace only what was summarized.** Assigning to `history[:]` discards turns that arrived after the snapshot, and calling `result()` unchecked can block a turn. Use this before the next turn:

```python
if pending and pending.done():
    summary, pending = pending.result(), None
    if summary.stop_reason == "compaction":
        history[:held] = [{"role": "assistant", "content": summary.content}]
```

**Carry the beta forward.** The normal turn requests aren't touched by this change, yet they need `compact-2026-09-04` as well once a summary sits in the history.